A teleprompter app for video creators displays whatever text comes with the opening event of Claude's streamed script. The screen stays blank, and the developer suspects a failed request.

The blank is expected. In a Messages API stream, a text block starts with an empty `text` string, grows through `text_delta` fragments and then closes:

```sse
event: content_block_start
data: {"type": "content_block_start", "index": 0, "content_block": {"type": "text", "text": ""}}

event: content_block_delta
data: {"type": "content_block_delta", "index": 0, "delta": {"type": "text_delta", "text": "Hello"}}

event: content_block_delta
data: {"type": "content_block_delta", "index": 0, "delta": {"type": "text_delta", "text": "!"}}

event: content_block_stop
data: {"type": "content_block_stop", "index": 0}
```

The app should treat `content_block_start` as the cue to open an empty buffer for that `index`, append each fragment's `text` in order, and mark the block finished at `content_block_stop`. The events above produce "Hello!".